**`"str_replace_based_edit_tool"` on `text_editor_20250429`**

`"str_replace_based_edit_tool"` is the value of the `name` field on the `text_editor_20250429` text editor tool in the Claude API's beta Messages API. The model calls the tool by this name, and the same name identifies the tool in `tool_use` blocks. The string `text_editor_20250429` is the definition's `type`, a separate field.

```json
{
  "type": "text_editor_20250429",
  "name": "str_replace_based_edit_tool"
}
```